**`ccr_role_channel_assignment_deleted` (Compliance API activity)**

`ccr_role_channel_assignment_deleted` appears in the Compliance API feed, `GET /v1/compliance/activities`, when an org owner or admin removes an RBAC (role-based access control) role's channel assignment row. After the removal, the role reverts to granting zero channels. The activity's `role_id` is the tagged ID of the affected role. Its `previous_channel_count` is the number of (team, channel) pairs that the role was assigned before the deletion.